"The tests pass, so why does it matter who typed the code?" A freelance programmer asks this after a friend tells him to mention his AI agent in a pull request to Model Context Protocol (MCP). He would sooner leave it out and let the patch speak for itself.

The MCP project's AI Contribution Policy requires the disclosure and gives two reasons, both about the reviewers. Keeping quiet about AI assistance disrespects the time of the people who review the contribution. It also makes it hard for them to judge how much scrutiny the change needs. So the freelancer should state that he used an agent and to what extent, for instance for code generation. He could skip the note only for a trivial change like a spacing or typo fix.